**I assumed every finished workflow run has `result.error`, just empty on success. My code throws on the successful ones. Why?**

That field exists on only one variant. In Claude Managed Agents (beta), a dynamic workflow run's outcome is the `result` on `workflow_run.status_ended`, which is always the run's last status event. `result` is a union on `type`: `{"type": "completed"}`, `{"type": "stopped"}`, or `{"type": "error", "error": {...}}`. Check the type before touching `error`, as in this Python, where the event is a dict:

```python
result = event["result"]
if result["type"] == "error":
    print(result["error"]["type"], result["error"]["message"])
else:
    print("ended:", result["type"])
```

A `completed` result means the workflow finished, which is no sign that the work passed. The set of types can grow, so treat an unknown one as a run that ended some other way.